**Anatomy of a refusal body, field by field**

Suppose that a product bills a customer's Claude organization through linked billing (Claude Platform OAuth, beta) and the Claude API refuses a `/v1/messages` request with this body:

```json
{
  "type": "error",
  "error": {
    "type": "billing_error",
    "message": "...",
    "details": {
      "error_code": "linked_organization_spend_limit_reached"
    }
  }
}
```

**`error.type`** is the broad error type, here `billing_error`. For linked billing's `401` and `503` errors, it and the HTTP status are what you match on, because those errors carry no error code.

**`error.message`** belongs in your logs in full, for every refused request.

**`error.details.error_code`** is the specific code. It is where `/v1/messages` puts the value; `/v1/chat/completions` doesn't send it.

**The request ID** is in a header, not in the body shown. Read `request-id` on `/v1/messages` and `x-request-id` on `/v1/chat/completions`, and log it beside the message.

Two properties of such a refusal matter for cost and retries. First, when the API refuses a request before Claude starts a reply, nobody is billed: not you and not the customer. Second, after a `402` or `403`, an identical request doesn't help for as long as the cause lasts. The exception is the first seconds of a new connection, the record that ties the customer's organization to your user profile.

A handler that inspects only HTTP error statuses has one gap. The code `linked_organization_billing_unavailable` can also arrive inside a streamed reply, so the code that reads the stream has to look for it too.